**`404` in the `zoom-mcp` error reference**

`404`, according to the error reference in the `zoom-mcp` skill of the partner-built Zoom plugin for Claude, is a possible downstream resource-not-found response. The skill's fix is to re-discover the target using one of two tools on the Zoom MCP server: `search_meetings`, which searches meetings, or `recordings_list`, which lists a user's cloud recordings.